The daily-production-report skill in the Claude for Manufacturing plugin produces the morning production report. That report includes output against plan by line, cell and product. It gives OEE (overall equipment effectiveness) with availability, performance and quality shown separately, and it contains a downtime log ranked by minutes among other measures.